Cyera's rollout of Claude Cowork succeeded because of employee enablement and executive buy-in, according to Steve Klementowski, the company's VP of AI. Enablement meant about 20 department-specific sessions, office hours twice a week, someone from the AI engineering and data side on call 24/7 for pressing issues, and a day-long livestream in which Joe Tustin showed off Cowork's capabilities. Klementowski also spoke at a few all-hands meetings about why the change was happening and when.